An executive assistant's teammate installs an example script, receives an invitation, and wonders why nothing appears on the calendar. The script is the Meeting Request Extractor from the Claude Agent SDK email agent demo, a TypeScript listener that runs on each received email. Its description says that it "creates calendar events", but the example handler contains no such step. Once Claude confirms that an email is a meeting request, the handler performs three actions, where `meetingInfo` is the formatted text of the meeting details:

```typescript
await context.notify(meetingInfo, {
  priority: "high"
});

await context.addLabel(email.messageId, "meetings");
await context.starEmail(email.messageId);
```

The user gets a high-priority notification, and the message receives the `meetings` label and a star so that it is easy to find. That suits someone who wants invitations surfaced. Anyone who needs calendar entries has to add that code to the handler.